`run_conversation` is the Python conversation function in Claude Academy's "Claude with Amazon Bedrock" course. It offers Claude several tools at once by passing all of their JSON schemas to the course's `chat` function in a single `tools` array. Each schema defines one tool's expected parameters and their types. With the reminder project complete, the array holds three entries:

```python
tools=[
    get_current_datetime_schema,
    add_duration_to_datetime_schema,
    set_reminder_schema
]
```